Negative overdue money is something skills in Anthropic's Small Business plugin are told not to report. If a QuickBooks payables aging summary shows a number below zero, credits have been subtracted inside it, and the owner should be told that the vendor holds a credit. The plugin's `ap-processor` skill extends that reading to any aging source with its rule that "a vendor total is a net figure." Its payables twin, in the words of the QuickBooks report traps file, is Trap 6.